Years of catering orders taught Devon that customers rarely want just one side dish. His Model Context Protocol (MCP) server asks the user for choices through elicitation, and its early code worked around the one-answer limit by asking the same question three times. He wonders why the old schema forced that.

MCP proposal SEP-1330, created on 2025-08-11, named two problems with the earlier `EnumSchema`, the schema for a fixed list of values. First, it added titles to enumerated values in a non-standard way. Second, it limited enums to a single selection, both in elicitation and in any other schema object that might adopt `EnumSchema` in the future.

Devon had run into the second problem, which the proposal answered with multi-select enums. Because SEP-1330 is a historical record, the current MCP specification and its changelog hold the binding rules.